**Start a timer on the trial run**

Will the full eval of a Claude app finish over lunch or take the afternoon? A hunch should never settle that. Time a trial run of M cases from start to finish, work out how many times larger the full set of N cases is, and multiply the measured time by that ratio. If 5 cases took 3 minutes and the full set holds 200, the ratio is 40 and the projection is 120 minutes. The result is the wall-clock per full run, written `(pilot wall-clock) × (N cases / M pilot cases)`.